A `400` error on the event that used to assign work, right after self-hosted Claude Managed Agents was upgraded from 0.16.0 or earlier, points to a removed feature. Rewrite the client so that the task travels in a `user.message`. When scheduling the upgrade, also allow work that is awaiting a verdict to complete, because it will receive none afterward. Both steps follow from outcomes, and the `user.define_outcome` event, being unavailable in releases after 0.16.0.